# How to allow a Google host without a credential in Claude Tag

A Google Cloud identity connected to Claude Tag with **Block requests that mint new credentials** selected refuses any `POST` labeled as a form. The HTTP 403 reason begins "request blocked: this credential has restrict_credential_minting set, so a POST with a form body is refused". When Claude builds the request itself, ask it to send JSON with `Content-Type: application/json` or the body's real content type.

Use the steps below for a different case: a web page that Claude opened sends the request, and Claude doesn't need the Google Cloud identity on that host.

**Warning.** On a shared host whose paths don't name your own bucket or project, this change lets Claude send data to other Google customers' projects. Path patterns can't prevent that.

1. Open the connection's **Edit connection** dialog and take the host out of **Allowed hosts**.
2. If a wildcard like `*.googleapis.com` covers the host, swap it for the specific hosts where Claude needs the identity.
3. If the list would end up empty, remove the connection instead.
4. Repeat these edits for every other connection and connector in the channel that covers the host.
5. Start adding the host as an allowed domain. New entries are **Read-only**, so open **Advanced** before clicking **Add**.
6. Under **Methods**, select **Custom**, then choose `POST` and any other methods Claude needs on that host.
7. For a shared host such as `storage.googleapis.com`, enter the start of each needed path in **Path patterns (optional)**, for example `^/example-bucket/`.
8. Click **Add**.

The entry's limits hold even when the channel's environment allows the host.